Running a worker inside your network does not give a Claude Managed Agents (beta) agent a path to your private MCP server, because the connection to MCP servers comes from Anthropic. A server in front of a company wiki or ticket system can be reached through an MCP tunnel instead, with either environment type. You must request access first: the feature is a research preview, offered on the Claude API only.